**Opus 5.5 vs. Opus 5 on Optiver's exam: what were the results?**

Optiver, a global trading firm, found that Claude Opus 5.5 at medium effort scored 75.7% on its 88-question trading intern exam, while Claude Opus 5 at extra-high effort scored 75.0%. Opus 5.5 also used 53% fewer output tokens. Effort is the setting that determines how much a model reasons, checks, and explores before answering, so the new model matched the old model's extra-high score at a lower setting, for about half the reasoning budget. Each model took the full exam five times at each effort level, without tools. Anthropic reported the results in "How to evaluate new models."